**Q: Type plugin for Claude: read-only?**

It is not read-only. The Claude marketplace listing for Type, a shared workspace where teams build on each other's AI work, names several things that can be made or changed through the plugin. Claude can create shared documents and update existing ones. It can build apps and dashboards. Recurring workflows can be set up in your Type workspace as well. These abilities come in addition to the reading side of the plugin, such as searching team discussions. The listing adds that access follows the Type organization you select during sign-in and your existing permissions.